**Q: More pull requests don't automatically mean happier users. How does Spotify plan to show that its AI gains reach users or revenue?**

Spotify's approach is a chain of links, which it was still building when Niklas Gustavsson, its Chief Architect and VP of Engineering, described it to Anthropic's Boris Cherny in an Office Hours interview. The first link connects engineers' deliverables, meaning pull requests (PRs) and deployments, to what Spotify calls a "work item," which is basically its planned work. The work item then connects to A/B tests and rollouts. From those, Spotify would attribute back and say how a given PR contributed to user value. Gustavsson presented this as the intent and not a finished system: "That's the idea, and we're trying to build those connections right now."